`{service}_mcp` and `{service}-mcp-server` are the two server naming patterns in the MCP server best practices reference, a file in the mcp-builder skill of Anthropic's anthropics/skills GitHub repository. The first is for Python servers and is written in lowercase with underscores. The second is for Node/TypeScript servers and is written in lowercase with hyphens. In both, `{service}` stands for the service that the server integrates.

```
Python:          slack_mcp, github_mcp, jira_mcp
Node/TypeScript: slack-mcp-server, github-mcp-server, jira-mcp-server
```